A security lead at a messaging company has fixed three flaws in the same file parser this year and expects a fourth. She asks whether there is a better use of her team's time than patching one flaw after another.

The Claude Security plugin's Default Attack Surface Reduction stage makes an argument for closing off access. In its words, "A vulnerability report removes one bug." A reachability gate, meaning a change that stops attackers from getting to some code, puts every bug in that code out of reach, including bugs not yet found.

The stage names the highest-leverage targets as complex code that can move from pre-authentication to post-authentication reachability, so that an attacker must log in first, or from 0-click to 1-click, so that a victim must take an action first. Her parser would fit if it could make either move.